**Batch requests that were never attempted**

Some requests in a Claude API Message Batch get no processing attempt, because of cancellation or expiration. The `result` on their line has no output and no error response to read; it holds only a `type` that gives the reason. For cancellation the value is `"canceled"`, in a `MessageBatchCanceledResult`. For expiration the value is `"expired"`, in a `MessageBatchExpiredResult`.